The worked example in the claude-for-manufacturing plugin's pulse day record contract shows that a missing downtime export does not blank a whole day. The pulse day record is the per-site daily row from which the dashboard draws its trend. In the sample record for 31 August, the downtime export did not land, so the trend shows a gap for OEE and downtime. It still shows a point for quality, which could be computed without that export:

```yaml
record_key: Fairview_2026-08-31
oee: null
quality: 0.981
downtime_minutes_total: null
```